Seeding the assistant's first words, setting a manual thinking budget and tuning sampling are habits that an older Haiku integration may carry. All three fail once a Claude Haiku 4.5 codebase points at Claude Haiku 5.5: assistant prefill, `budget_tokens` and non-default sampling parameters each return a 400. Remove sampling parameters entirely when sending the header below, because under that API version no value for them is accepted by Claude Haiku 5.5.

```
anthropic-version: 2026-10-21
```